**Does SEP-990 replace MCP's OAuth flow? Do all clients have to migrate?**

No on both counts, as the design was accepted. SEP-990, the Model Context Protocol (MCP) proposal created on 2025-06-04, was designed to augment the existing MCP OAuth profile. It adds an alternative for cases where the client is used under an enterprise identity provider (IdP), meaning an organization's own login system. MCP clients can opt in to this profile when they need it.

Because SEP-990 has Final status and is preserved as a record of the accepted design, it doesn't reflect protocol changes made afterward. The current MCP specification and its changelog are where the authoritative requirements for clients are stated.